# Decision guide: does the Claude Cowork EDR sensor beta apply to your organization?

Anthropic announced on November 2, 2026 that Claude Cowork supports endpoint detection and response (EDR) sensors in beta. An EDR sensor is security software that detects activity on a device, and the beta lets admins run theirs inside the virtual machine where Cowork runs code on the user's computer. The questions below show whether a deployment falls within the beta.

**1. Are the Cowork sessions local, and do they run in Claude Desktop?**
The beta covers local Cowork sessions in Claude Desktop.

**2. Which operating system do the computers use?**
Both macOS and Windows are covered.

**3. How does the organization access Claude?**
The beta is available on Team and Enterprise plans. It also covers access through Amazon Bedrock, Google Cloud, or Microsoft Foundry.

**4. Does the sensor come from a supported vendor?**
The sensor that IT deploys has to be a supported vendor's sensor.

**5. Can IT deploy it through MDM?**
MDM, or mobile device management, is the tooling that IT uses to push software to managed computers. Nothing is installed until IT deploys the sensor that way.

As an example, a company on an Enterprise plan whose staff run local Cowork sessions in Claude Desktop on Windows meets the first three conditions. That company still has no sensor in the Cowork virtual machine until its IT team deploys a supported vendor's sensor through MDM.